**Q: When I get a browser tool call back from the Claude API's beta Messages interface, I assume the model itself always made it. True?**

Not necessarily. The call can come from the model directly, or from a server tool acting on the model's behalf. The browser toolset's tool use blocks, such as `BetaBrowserFindToolUseBlock` and `BetaBrowserFormInputToolUseBlock`, have a field named `caller`, of type `BetaToolUseCaller`, that says which of those two parties invoked the call. The field is optional, so code that reads it should allow for its absence. It sits at the top level of the `tool_use` block, alongside `type`, `id`, `input`, `name` and `toolset_name`.